After saving a new setting for his architecture firm's Claude Desktop 3P deployment, an IT generalist starts drafting an email asking all sixty staff to quit and reopen the app so that it notices the update.

The app finds the change without that email. With the Enterprise Admin Console, the Anthropic-hosted site where administrators manage Claude Desktop 3P settings in a browser, Claude Desktop picks up configuration changes at launch. A running app also checks about every 10 minutes by default, and checks again after the device wakes.

Noticing a change and applying it are separate steps. Some settings, such as the token limit and the banner, apply without a relaunch. For settings that need one, each user has 24 hours by default to relaunch before the app requires a restart.